Before her first deployment, a developer at a news publisher wonders whether she must switch on a beta feature by hand to manage Slack attachments for Bundles from Terraform. She does not have to for the basic case. The `anthropic_beta_claude_tag_bundle_target` resource in the Anthropic Terraform provider always sends `experimental-claude-tag-2026-10-21` in the `anthropic-beta` header, whatever the configuration says.

Two other places contribute to that header. The provider has its own `betas` setting, and the resource has an optional `betas` argument, a list of strings. Values in the resource's list are sent in addition to the fixed value and to the provider's values. She can therefore leave the argument out unless this one resource needs a further beta value.